`allowAllClaudeAiMcps`, `sandbox.bwrapPath`, `sandbox.socatPath`, `sandbox.ripgrep`, `sandbox.filesystem.disabled`, `sandbox.network.strictAllowlist` and `forceRemoteSettingsRefresh` are Claude Code settings keys read from every admin source: remote settings, MDM or OS-level policies, and managed settings files. A lower-ranked MDM policy or file can therefore set them even though Claude Code, by default, takes most keys from one selected source. A commit-trailer opt-out in `attribution`, or in the deprecated `includeCoAuthoredBy`, counts from any tier.